Late on a Thursday, an account executive needs something he can forward to his director, not a pile of raw notes. He also wants the next call with the client scheduled and a follow-up message sent.

According to the Fireflies listing in the Claude marketplace, Fred, the Fireflies AI assistant that comes with the Fireflies connector, returns finished work. That can be an answer, a report, a brief, a follow-up draft or a PDF. The listing adds that Fred acts when the user asks it to: it can send a message, book a meeting or update a record in a connected app. So the executive can have Claude ask Fred for a PDF brief, then request that it book the meeting and send the message. Using Fred requires keeping the Fred permissions checked at connection, and its sessions can use his AI credits.